A wealth management researcher has a template that calls for a listed company's figures taken from its annual and quarterly regulatory filings. The 3-statement-model skill in Anthropic's anthropics/financial-services repository keeps its guidance for that job in a separate file, `references/sec-filings.md`, which gives detailed guidance on extracting data from SEC filings (10-K, 10-Q).

The pointer comes with a condition. Claude is sent to the file if the template specifically requires pulling data from SEC filings, and the skill says the reference is only needed when populating templates with public company data from regulatory filings. The researcher's template meets that condition. A colleague filling the same kind of model from a private firm's internal accounts would have no need for the file.